**I assumed the thinking signature was just metadata, so my MCP client drops it before sending tool results to Claude. Is that safe?**

No. When a Model Context Protocol (MCP) client replays Claude's assistant turn in a follow-up tool-use request, thinking blocks must go back unchanged, with their signature included. Otherwise the Claude API rejects the follow-up request. This matters in the Ruby client from the MCP "Build an MCP client" tutorial (docs version 2026-07-28), because its model, `claude-haiku-5-5`, thinks adaptively unless told otherwise. That client rebuilds a thinking block from the Anthropic Ruby SDK like this:

```ruby
when Anthropic::Models::ThinkingBlock
  { type: "thinking", thinking: block.thinking, signature: block.signature }
when Anthropic::Models::RedactedThinkingBlock
  { type: "redacted_thinking", data: block.data }
```

Copy both `thinking` and `signature` exactly as received, without editing either one.